`/install-github-app` is a Claude Code command that works with github.com only. On GitHub Enterprise Server (GHES), GitHub Actions for Claude Code is supported, but the workflow has to be set up manually since that command isn't an option. GitHub Actions is the way to run Claude in an organization's own CI infrastructure. GHES support is available for Team and Enterprise plans.